**Is there a way to list my organization's RBAC roles from Terraform, or do I have to look them up by hand?**

You can read them from Terraform. The Anthropic Terraform provider, which is in public beta and installs from the source address `anthropics/anthropic`, includes a data source named `anthropic_rbac_roles`. It returns a list of RBAC Roles in its read-only `items` attribute:

```hcl
data "anthropic_rbac_roles" "all" {}

output "roles" {
  value = data.anthropic_rbac_roles.all.items
}
```

Because the provider is beta pre-release software, Anthropic notes that breaking changes may require updates to your configuration. Install it only from `anthropics/anthropic`, the only official address: a provider runs with access to your Anthropic credentials, and one installed from another address could read them.